Priya runs platform engineering for a game studio and pushes an API address and a token to every developer from the claude.ai admin console. One laptop that failed to reach Anthropic at launch behaves as if neither value exists.

Her configuration is delivered through Claude Code's server-managed settings (Claude for Teams and Claude for Enterprise), and the laptop is running on its cached copy. Until the server confirms the payload, Claude Code holds back these cached `env` values:

- API routing and provider selection, including `ANTHROPIC_BASE_URL`, `CLAUDE_CODE_USE_BEDROCK`, `CLAUDE_CODE_USE_VERTEX`, and endpoint URLs such as `ANTHROPIC_BEDROCK_BASE_URL`
- Authentication credentials, such as `ANTHROPIC_API_KEY`, `ANTHROPIC_AUTH_TOKEN`, and `CLAUDE_CODE_OAUTH_TOKEN`
- The configuration-directory selector `CLAUDE_CONFIG_DIR`

Withholding stops a cached endpoint or credential from redirecting or re-authenticating the fetch that confirms the payload. It applies only to the server-fetched cache, so values set through MDM or `managed-settings.json` are not withheld.